**A non-error Workflow result can still contain failures**

Seeing `is_error` false on a Workflow result does not prove that all subagents succeeded in Anthropic's orchestration mode example (Claude API, Python SDK, `claude-opus-5-6`). Even if every subagent raises, each exception is written into the output as text:

```python
return f"(subagent failed: {type(error).__name__}: {error})"
```

Subtasks dropped for exceeding the per-call limit are likewise mentioned in a note rather than flagged. The flag turns true solely when normalizing the input leaves nothing to run, with the message "Workflow error: no usable subtasks were provided." The function applying this policy is `run_workflow(model, raw_subtasks)`.